Hannah, a product owner for a nonprofit's donation site, likes the idea of a weekly automated checkup of the code but dreads a pile of separate tickets on Monday. She also wants developers with work in progress to hear about anything serious.

The "Scheduled Repository Maintenance" example in the Claude Code Action solutions guide (`docs/solutions.md` in `anthropics/claude-code-action`) addresses both wishes in the last two lines of its `prompt`, the instructions given to Claude:

```yaml
Create a single issue summarizing any findings.
If critical security issues are found, also comment on open PRs.
```

The first line asks Claude to gather everything from the weekly checks, which include outdated dependencies and an `npm audit` scan, into one issue. The second is conditional: Claude is told to comment on open pull requests too if critical security issues turn up. The expected output is a weekly maintenance report as a GitHub issue.